Greater use of Anthropic's models and a wider technical relationship were the two aims that an executive named for a company using Claude to abstract clinical registry data, meaning to pull registry answers out of patient records. He said the company was excited to grow its usage of the models and looked forward to expanding the relationship while it explored new possibilities with Claude. The speaker was Andrew Crowder, Vice President of Engineering at Carta Healthcare, quoted in the Claude customer case study on that company.